Monday morning, five analysts at an insurance broker report that they can still sign in to Claude Enterprise but can no longer do things they did last week. Finance adds that the team's spending cap no longer seems to cover them. On Friday, a tidy-up job removed their team.

That matches what deleting a group does in the Admin API. `DELETE /v1/organizations/rbac_groups/{rbac_group_id}`, which needs the `write:rbac_groups` scope, has three effects on the people in it:

- They remain members of their organizations.
- They lose the permissions of the roles attached to the group.
- A group spend limit, if there was one, stops applying to them.

Before such a job deletes anything, it can read the group's `role_ids` and call `GET /v1/organizations/rbac_groups/{rbac_group_id}/members` to see who is affected. Groups owned by an identity provider (`scim`) reject deletion with 400. These endpoints serve Claude Enterprise organizations only.